Pull requests at a fintech team now arrive faster than its senior developers can read them, because AI agents are writing much of the code. The team lead needs a way to keep checking changes without falling behind. Anthropic's webinar "How Anthropic secures its agents," scheduled for January 20, 2027, calls this reviewing "at agent speed" and recommends three steps. First, tier code by risk, sorting changes according to how risky they are. Second, run review agents that are narrow and independent. Third, save human review for what matters most. Anthropic faces a related situation itself, since it says Claude writes most of the code it merges. Following the advice, the lead would sort changes into risk tiers, add narrow and independent review agents, and direct the senior developers to the changes that matter most.